Kenji opened a second terminal, ran a command against an MCP connection made in the first one, and it worked without asking for any credential. He wanted to know whether the background process accepted anyone.

It does not. `mcpdod`, the daemon behind the MCP Inspector v2 `mcpdo` command, requires a bearer token on every request. In shared mode, the default, the command that starts the daemon generates a random 256-bit token, and the daemon publishes it to `mcpdod.token` in the daemon directory with mode `0600`. Any `mcpdo` command run by the same user reads it from there.

The file is written when the daemon starts and removed at a clean shutdown, such as `mcpdo daemon stop`. After a crash, the next daemon writes a new token. Any process running under Kenji's UID that learns the directory can read it.